A knowledge cutoff of August 2025, the date up to which training data runs, belongs to the two Claude models Claude Opus 4.6 and Claude Sonnet 4.6. It falls one month after the July 2025 cutoff of Claude Haiku 4.5. A person who asks either 4.6 model about an event from 2026 is asking about a time past its cutoff, and the model may lack accurate information.